**Does resuming paused Claude responses work on the cloud platforms too?**

*We run Claude through Bedrock's Converse API, and another team is on Google Cloud. We'd both love to try Resumable Messages. Is it limited to Anthropic's own API?*

No, it reaches the cloud platforms too, though your Converse setup needs a change. Resumable Messages is in beta on the Claude API, Amazon Bedrock, Claude Platform on AWS, Microsoft Foundry, and Claude Models on Google Cloud. Both Google Cloud variants, Anthropic managed and Google managed, are included, so the other team is covered.

Amazon Bedrock carries two restrictions. The feature isn't offered in AWS GovCloud. And on Amazon Bedrock (bedrock-runtime), InvokeModel is the only route: Converse doesn't support it, so your team would have to call InvokeModel there.